"Using LLMs to secure source code", Anthropic's May 27, 2026 guide to working with Claude Opus, describes how findings change over repeated scans. The first run on a codebase typically yields the most. Later runs tend to turn up fewer vulnerabilities, though often more complex ones, since the simpler ones were patched earlier. The guide warns against expecting the nth run to find nothing: models are stochastic, and a large codebase can have a long tail of vulnerabilities that keep trickling in even when the code is unchanged.